`client.getRecordingClient()` returns the cloud recording controller in the Zoom Video SDK for Web. The Zoom plugin's video-sdk/web skill labels recording as host only. The controller offers `startCloudRecording()` and `stopCloudRecording()`, and the `recording-change` event on the main client reports the recording status in `payload.state`.

```javascript
const recordingClient = client.getRecordingClient();

await recordingClient.startCloudRecording();
await recordingClient.stopCloudRecording();

client.on('recording-change', (payload) => {
  console.log('Recording status:', payload.state);
});
```